A wedding planner named Tomás is chatting with Claude about a reception schedule. He would like the plan laid out as boxes, arrows and a task board, and he would rather describe that layout in words than leave the conversation to assemble it.

Vani by Zoho, a plugin in the Claude marketplace, is described as working this way. According to its listing, users connect Vani to Claude and build their workspace by describing it: "Say what you need and your Space takes shape - diagrams, shapes, text, connectors, Kanban boards, and more - without leaving the chat." A Space is the Vani area where that content appears.

For Tomás, the steps are to connect Vani to Claude and then state in the chat what he needs, such as a diagram of the evening and a Kanban board, a board of task cards in columns, for vendor tasks.